**Why a stalled MCP tunnel rollout on Kubernetes is urgent**

Old pods left over from a stalled rollout keep a Claude Enterprise MCP tunnel serving only up to their next restart. That limit is why the cause of a stall needs fixing right away. A finished change on Kubernetes looks different: the old pods are all gone, and every new pod has connected to Anthropic, which is the state reported as Ready.